The `incident-triage-runbook` skill in Anthropic's "Ship Your First Managed Agent" workshop (anthropics/cwc-workshops) adds a file-writing duty on one condition: the agent was handed an incident id. In that case, besides its short reply ending in a root-cause line, the agent saves a structured JSON version of its findings at this path, with the id as the file name:

```
/workspace/findings/<INCIDENT_ID>.json
```

The file exists so that the postmortem can be built from it.